The `worker-classification` skill in Anthropic's claude-for-legal employment-legal plugin has Claude hand a non-lawyer a brief for an attorney when the user has not yet reviewed the classification with one. The brief covers the arrangement as described (work, control, economics, structure), the jurisdiction and which tests were applied, and test-by-test results with cites and currency. It also includes the gap analysis, marked 🔴 for significant risks, 🟡 for weaker points and ✅ for clean factors, with weak prongs called out. Open questions, what could go wrong, and what to ask the attorney complete it.